A message appears in the customer feedback channel in Slack: exports drop rows with empty dates. Nadia, who sorts these reports, can't tell whether the software is broken or was designed that way, and she hesitates to file a ticket that engineers may simply close.

Claude Tag can triage the report where it arrived, as long as an admin granted the GitHub repository to that channel. Nadia asks for both possible outcomes:

```text
@Claude a user reports that exports drop rows with empty dates. In acme/data-pipeline, is that a bug or intended behavior? If it's a bug, open a draft PR with a fix; if it's intended, explain here what the code does.
```

Claude investigates the repository, then opens a draft fix or explains the behavior. Since the prompt requests either one, the thread receives an answer even when dropping those rows turns out to be intended.